A technical writer asks Claude Code for JSON because she keeps the session details, but her weekly note needs only the answer. She has been copying it out of the surrounding metadata by hand.

A tool like jq can extract specific fields from the output of `claude -p --output-format json`, Claude Code's non-interactive mode with JSON output. The text answer is in `result`. A run that adds `--json-schema` puts its schema-conforming data in `structured_output`:

```bash
# Extract the text result
claude -p "Summarize this project" --output-format json | jq -r '.result'

# Extract structured output
claude -p "Extract function names from auth.py" \
  --output-format json \
  --json-schema '{"type":"object","properties":{"functions":{"type":"array","items":{"type":"string"}}},"required":["functions"]}' \
| jq '.structured_output'
```

The `-r` flag prints raw strings without quotes. In an unattended script, check `is_error` before using `result`, and check that `structured_output` is present.